On Monday morning, a help desk analyst pushes `disableAutoUpdates` set to `true` to stop plugins from updating in Claude Desktop on third-party (3P). By afternoon, two developers report that plugins updated anyway. One has had the same Code session open since Friday, and the other restarted but still gets updates.

The first report comes from timing. The three keys that stop automatic plugin updates (`disableAutoUpdates` or `disableNonessentialTelemetry` set to `true`, and `userPluginMarketplacesEnabled` set to `false`) apply only to Code sessions that start after the key reaches the device. A session that started earlier can still update plugins, so this developer needs to start a new Code session.

For the second report, the analyst should check the developer's own Claude Code settings for `FORCE_AUTOUPDATE_PLUGINS`. A user who sets it turns plugin updates in Code sessions back on.